"Session tool runner" names the helper that Anthropic's Python, TypeScript and Go SDKs provide for Managed Agents. Its job is to execute the developer's tools for the custom tool calls that a Managed Agents session makes. It does not drive the agent loop, because the session does that itself. This sets it apart from the tool runner used with the Messages API, which handles the agentic loop in the SDK. Tool runner support for Managed Agents is in beta and is listed for the Claude API and Claude Platform on AWS.